Moving an IT ticket to resolution involves jobs that monday.com has mapped to three AI agents, as listed by claude.com in August 2026. Classifying tickets, resolving common requests automatically, and escalating with full context belong to the Intake & Triage Agent. Finding knowledge gaps and drafting new knowledge-base articles go to the Knowledge Agent. Detecting incidents, opening war rooms, and triggering post-mortems are the work of the Incident Agent.